**Questions and answers: choosing a model, as covered at Code with Claude**

*Which Code with Claude session deals with choosing between models?*
The session on picking the right model does. Anthropic lists it on claude.com among its Code with Claude session pages.

*What does it cover?*
According to Anthropic, it covers practical, hands-on techniques for testing models and for comparing them with one another.

*What are the models measured against?*
They are measured against the developer's own use case, which is the specific task that the developer wants a model to handle. Anthropic's wording for this is "testing and comparing models against your use case."

*When are these techniques meant to be applied?*
The occasion is the arrival of a new model. Anthropic ties the session's purpose to "each time a new release ships," so the choice comes up again with every release.

*What should a developer be able to do afterward?*
Anthropic's stated purpose is that the developer can "make a confident call" on which model to use, having tested and compared the candidates on their own use case.